Some requests can be missing from the console output of C# code that handles Claude message batch results with just two branches. The code below, written for the Anthropic C# SDK, prints successes and errors, but canceled and expired items fall through and print nothing.

```csharp
if (item.Result.TryPickSucceeded(out var ok))
{
    Console.WriteLine($"{item.CustomID}: succeeded");
}
else if (item.Result.TryPickErrored(out var failed))
{
    Console.WriteLine($"{item.CustomID}: errored");
}
```

To account for the remaining items, also test `item.Result` with `TryPickCanceled` and `TryPickExpired`.